`inferenceGatewayOidc` and `inferenceIdpOidc` each head a pair of OIDC sign-in keys in Claude Desktop on 3P (third-party). `inferenceGatewayOidc`, shown as "Gateway SSO IdP (OIDC)", goes with `inferenceGatewayOidcAuthFlow`, shown as "Gateway sign-in flow". `inferenceIdpOidc`, shown as "Identity provider (OIDC)", goes with `inferenceIdpAuthFlow`, shown as "Identity provider sign-in flow". All four are managed-configuration keys in the Connection category that also work with the Admin Console.